**Mixing a connected CRM with a slow in-house job**

A sales-operations assistant on the Claude Messages API reaches a CRM through the MCP connector. It also has an in-house forecasting tool that takes a long time, which the developer runs as an async tool. One CRM export is sluggish too, and the developer would like to let it finish in the background in the same way.

The combination is allowed, but that last step isn't. Server tools, the MCP connector and programmatic tool calling are all supported with async tools, with limits. They can appear in the same request, yet their own calls can't be async.

The forecasting tool can therefore deliver its result late, while the CRM export made through the MCP connector cannot. Specific rules also govern what to send beside server tools in a request, and the developer's loop needs to follow them.